Claude's inline visuals are diagrams, charts and tools that show up within Claude's answer, in the flow of the conversation and not in a side panel. For anyone who has used Artifacts in Claude, an inline visual is the lighter version. The feature runs on claude.ai on the web and in the desktop apps and is open to all plans while in beta. It is not on mobile yet.